**Writing a pipeline step around `ant apply`. Does it have `--dry-run` or `--yes`, or is it a bare command with no options?**

Both of those exist. `ant apply` belongs to `ant`, Anthropic's CLI for Claude Platform, and it manages agents, environments, skills, memory stores, vaults and deployments as version-controlled files. Its flags include these six:

```
--dry-run
--yes
--force
--prune
--upgrade
--lock-file
```

The command also uses a file named `claude-lock.json` and has a documented CI setup, which is the place to start for a pipeline step. Check each flag's exact behavior on the `ant apply` page on platform.claude.com before you script it, rather than assuming it matches a flag of the same name in another tool.